An install of a GitHub Enterprise Server (GHES) plugin marketplace can fail even though the marketplace and the project share one instance, and a marketplace on any other host than the project's cannot be reached at all. Both outcomes come from a sandbox whose git credentials cover only the repositories of the session. The surface with these limits is the Claude Code cloud session, which clones marketplaces inside that sandbox. The Claude Code CLI, managed settings and claude.ai are the alternatives to use. GHES support requires a Team or Enterprise plan.